Aoife, the IT generalist at a brewery, pasted a link to the company emblem into her Claude Desktop on 3P configuration, and the app still shows users' initials. The string key `deploymentLogo` (since version 5.11492.0) does not read web addresses. Its value must be this prefix followed by the file's base64 text:

```
data:image/png;base64,
```

Line breaks in the value are ignored. The limits are 32,768 characters, which is a file of about 24 KB, and 1,024 pixels a side. A picture that is not square gets cropped. In Setup, she can simply choose an image.

Once set, the logo replaces the user's initials at the app's bottom left and appears in announcements. Unset, there is no logo. The key is not available in the Admin Console.